**Q: My code rebuilds the message history from a database before each Claude API call and refreshes the "current step" note in every old turn so nothing is outdated. Good hygiene?**

With prompt caching on, it costs you money. Claude's cache only matches when the request prefix is identical, byte for byte, to what was cached. Rewriting the note in an old turn changes that prefix, and so does deleting the note. Everything after the edit is then written to the cache again instead of read.

Store each turn exactly as you first sent it and resend it that way, with the outdated note still inside. Add the current note only at the end of the newest user turn, after the last cache breakpoint. On the next request, that turn becomes history and also stays unchanged.